A developer who maintains a desktop application written in C++ with a QML interface wants an AI agent to look over her changes before she asks a colleague to review them. She also needs help writing documentation for the classes she has touched.

Qt Development Skills, a plugin listed in the Claude marketplace, covers both jobs. It provides agentic engineering skills for Qt software development, including Qt C++/QML code review, QML coding, and Qt C++/QML code documentation. The review skill fits her first goal and the documentation skill fits her second.

The plugin's listing carries a warning: "These skills use AI and can make mistakes. Always double-check the output carefully." She therefore reads each review comment and each generated piece of documentation against her own code before accepting it.